The `breaking-changes` job is a CI check in the anthropics/terraform-provider-anthropic repository, implemented in `tools/tfcompat` and described in `tools/README.md`. It has Terraform validate, plan and plan to destroy the same configurations and state under both the base branch and the head, which is the pull request's version. The job fails on anything the head treats worse. REVIEW.md, the repository's review instructions, tells reviewers to report a break even when the job should catch it too.